Leaving PgBouncer transaction mode before an upgrade to self-hosted Claude Managed Agents 0.20.0 starts with connection capacity. The database, and any pool, must allow 29 connections for each server on Docker Compose, or 58 for each server on Kubernetes. Once that allowance is in place, choose one of two targets: connect the servers directly to the database, or keep PgBouncer and change it to session mode. Requests can fail during the switch, so a quiet time is the right moment for it.